One kind of runner is excluded when you set a supervisor to restart Claude Code self-hosted runners after they exit. A runner whose work order can be used only once should be left stopped, and that describes the on-demand runner. Runners are the processes inside your network that execute Claude Code cloud sessions for a self-hosted environment (a public beta for Team and Enterprise plans). Keep on-demand runners out of any restart-on-exit policy.